**Q: What do I need in place before my first Claude Managed Agents call? And does it change if I'm on AWS or Google Cloud?**

For the Claude Managed Agents beta on the Claude API, you need two things. First is a Claude Console account, which you can sign up for at platform.claude.com, or sign in to if you already have one. Second is a way to authenticate, such as signing in with the `ant` CLI or setting an API key.

Claude Platform on AWS and Claude Models on Google Cloud (Anthropic managed) each have setup steps of their own. On either of those, follow that platform's steps instead, then adapt examples written for the Claude API to its way of making requests.